Ravi maintains a chat widget for a science museum. He prints the first piece of Claude's reply on screen, and visitors see notes about which lookup to run instead of an answer. His code also cannot find the lookup request in that piece.

The layout of the reply explains both symptoms. The Claude Cookbook recipe on using the Wolfram Alpha LLM API as a tool (April 3, 2024; Anthropic Python SDK, with the model set to `claude-haiku-5-5`) prints the initial response, the one with stop reason `tool_use`. In that example output its content holds two blocks in order. First comes a block of type `text`, carrying Claude's reasoning inside `<thinking>` tags. Second comes a block of type `tool_use`, which is the actual call to the `wolfram_alpha` tool.

Ravi should read the call from the block of type `tool_use` and show visitors the later response, whose stop reason is `end_turn`.